Every Friday, a scheduled task in Cowork was meant to summarize a sales workbook that Dana kept on her Windows PC's second drive. One week the task ran, but the app said that it couldn't attach the file.

The workbook was encrypted with EFS, Windows file encryption. Claude Desktop v6.28899.6 (2026-11-20) changed Cowork attachments on Windows: a file encrypted with EFS is no longer attached from a local drive other than the app's data drive, or from some sync folders. The failed attachment doesn't stop the work. The app reports that it couldn't attach the file, the message or scheduled task goes ahead without it, and Claude is told. Dana's workbook met both conditions, being encrypted with EFS and stored on a local drive other than the one that holds the app's data.